**Our Claude replies are a couple of sentences long, but output tokens look far bigger than that. What could be eating them?**

Thinking is one candidate. If your Claude API requests omit both `thinking` and `effort`, the model falls back to its defaults, and a default that runs thinking adds output tokens that the short visible reply does not reveal. In a cost profile, that is a hidden output-token line item.

Whether it applies depends on your model, and per-model defaults change across releases, so look up what your exact model does when both parameters are omitted, in current documentation or the live Models API. To measure it, log `response.usage` for each request. Where the response carries it, `usage.output_tokens_details.thinking_tokens` meters thinking spend directly.